The server entries in a Cowork plugin's `.mcp.json` take different fields by type, as the examples in Anthropic's create-cowork-plugin skill show. A stdio server, which runs as a local process, is given `command`, `args` and `env`:

```json
{
  "mcpServers": {
    "my-server": {
      "command": "node",
      "args": ["${CLAUDE_PLUGIN_ROOT}/servers/server.js"],
      "env": {
        "API_KEY": "${API_KEY}"
      }
    }
  }
}
```

An SSE server has `"type": "sse"` and a `url`, such as `https://mcp.asana.com/sse` for Asana. An HTTP server has `"type": "http"`, a `url`, and can set `headers`.